Someone looking for a Claude Fable model whose training data reaches June 2026 has two to choose from: Claude Fable 5.1 and Claude Fable 5.2. The two share this knowledge cutoff, which is the point where training data ends. Claude Fable 5 stops earlier, at January 2026. Questions about events later than June 2026 may not get accurate information from either Fable 5.1 or Fable 5.2.